Adaeze is writing a parser for a small admin tool. She assumed that asking for a Claude Tag Bundle's credentials would return a bare JSON array, and her code fails when it tries to iterate over the top level.

The response of the Claude API's beta List Bundle Credentials endpoint (`GET /v1/organizations/claude_tag/bundles/{bundle_id}/credentials`) is an object with two fields. The first, `data`, is an array of `BetaClaudeTagBundleCredential` objects: the credentials on the current page, newest first. The second, `next_page`, is either a string cursor for fetching the following page or null on the last page.

Adaeze should therefore loop over `data` rather than over the whole body. Her type for `next_page` has to allow null, because the final page returns null there instead of a string.